# Plan Review: Switching Between Personal Claude Accounts

Dev wants to replace his personal Claude account with a new one under a different email address. He proposes this plan:

1. Close the old account.
2. Use the data export that Anthropic emails when the account closes.
3. Import that export into the new personal account.
4. Open his artifacts from the links in the export.

**Steps 1 and 2 are in the wrong order.** The export emailed at closure may lack some newer chats or their messages, and it can't be repeated. Dev should export his data before the account closes. If he ends up depending on the closure email and its link has expired or won't open, he needs to contact Support soon, because once the account's data is deleted the export can't be sent again. An owner of his organization may need to reach out for him.

**Step 3 cannot be done.** Exported Claude data can't be imported into another personal account, and Anthropic doesn't support migration between personal accounts.

**Step 4 will fail.** Artifact links can't be opened after an account is deleted or closed. The closure export includes no copies of artifacts, and even where it lists links, they shouldn't be relied on to open.

**Revised plan:**

1. Save each artifact worth keeping while the old account is open.
2. Run an export from the old account and download it.
3. Close the old account.
4. Start the new account without the old history, keeping the export as a separate copy.